**Q: As a Slack admin, can I narrow where Claude looks when it searches our Slack? I'd like it to stick to the channels we've actually put it in.**

Yes, with the "Channels Claude can search" admin setting in Claude Tag. The Claude Code 2.1.283 release (September 25, 2026) added it. The setting limits Claude's Slack search to public channels that Claude has been added to, so a channel has to meet both conditions: it is public, and Claude has been added to it.

You can set it at three levels: per organization, per workspace or per channel. That lets you apply the limit across the whole organization or only to particular workspaces and channels.